**Q: I moved my Claude Code config with `CLAUDE_CONFIG_DIR`, but a `child-logs` folder still sits in `~/.claude`. Bug? Also, where do debug logs normally go?**

It isn't a bug. `child-logs/` holds the per-session logs from `claude remote-control`, and that directory stays in `~/.claude` even when you set the `CLAUDE_CONFIG_DIR` environment variable.

Debug logs are separate. Claude Code writes one set per session to `~/.claude/debug/`, and only while debug logging is on, for example when you start with the `--debug` flag or run `/debug` in a session:

```bash
claude --debug
```

Files in both directories are deleted automatically once they are older than `cleanupPeriodDays`, which is 30 days unless you change it.